# Worked example: scaffolding a shopping assistant with commerce-builder

A developer at an online store wants a shopping assistant that runs against the store's own systems. The commerce-builder plugin for Claude Code handles this: it scaffolds an agent on the packages of the `anthropics/commerce-agents` repository, or reviews an agent that already exists.

The developer first clones the repository, because the plugin reads it as the reference. Then they install the plugin, start Claude Code and describe the agent:

```bash
claude plugin marketplace add anthropics/commerce-agents
claude plugin install commerce-builder@claude-commerce-agents
claude
/scaffold-commerce-agent a shopping assistant for our store
```

`/scaffold-commerce-agent` asks about the developer's stack, plays the plan back, and builds the project.

The target is the repository's shopping agent, which can search, compare, plan, fill the cart, handle order and policy questions, and remember what a customer shares. Its five flows are the skills in `shopping-agent/skills/`. To connect it to the store, a deployment implements `StorefrontBackend` over its catalog, cart, order and policy systems. The repository's `docs/` directory is relevant at this point: `backends.md` covers mapping one's own systems, `safety.md` covers the enforced rules, and `deployment.md` covers other platforms.

With the project built, the developer can continue with `/add-commerce-flow` and `/author-commerce-evals`. Had the store already owned an agent, the starting point would have been `/review-commerce-agent` instead. Typing these command names is optional, since each command also runs when a request matches its description.